**Moving an older MCP proposal to its next review**

An author with a Model Context Protocol (MCP) proposal opened before the six-month release cycle began might wonder whether to start over with a new pull request. That is unnecessary, because the existing number, discussion history and finished decisions all carry forward. The proposal cannot reach its next formal review, however, until a working group or the Core Maintainer group sponsors it and it has been entered in the review queue. These terms apply to every Specification Enhancement Proposal (SEP) pull request that predates the cycle.